For the `retention overrides` 503 on the Compliance API endpoint that lists local sessions, two recoveries work. Retry later from the beginning with no `page` parameter, or shrink the `created_at` window until the request succeeds and export the skipped range separately on a later run. Avoid parking the walk and picking it up with the old token. The list endpoint still accepts a page token older than 24 hours, but it re-evaluates the token against the current retention boundary, which can cause sessions to be skipped.